**Q: I've now fixed the same mistake three separate times with Claude Tag, and it keeps coming back in new threads. What am I doing wrong?**

Most likely you gave the correction once inside a thread without saying that it was meant for the channel going forward. Tell Claude Tag explicitly to save it to memory, the set of notes it can use in later threads:

```
@Claude remember for this channel: We prioritize by impact to retention, not just effort.
```

The phrase `@Claude remember for this channel: …` suits anything that matters, including corrections, preferences, and the reason behind a decision. Corrections are particularly valuable because they help Claude's work in that channel improve over time. After saving, give Claude similar work in a new thread and see whether its answer shifts.